**Q: Our directory stores a couple of addresses per person. Does it matter which one we send to Claude for Government as the primary email in SCIM?**

It matters. Configure your identity provider to send the address each person signs in with as the primary SCIM email.

Sending a different address causes two problems. A new directory entry with that other address creates a second account as soon as a provisioning rule, which assigns directory-managed people to an organization, places it. A later deactivation in your directory then fails to reach the account the person really uses in Claude for Government.